"Compare this quarter's earnings across the top five cloud providers" cannot be answered by lookup alone or by calculation alone, since it requires current figures and real computation on them. A Claude Platform agent usually handles such a request by searching first, then running code, then searching again only if something proved to be missing. The Anthropic-provided tools behind that sequence are web search and code execution.